A developer at a furniture retailer has written a small function that checks warehouse stock, and he wants Claude to run it when a shopper asks about a sofa. He can't picture what actually travels between the application and his code once Claude decides a lookup is needed.

If he offers the function as a tool on a Model Context Protocol (MCP) server, the exchange takes two JSON messages. When Claude needs to call the tool, the MCP client sends the server a "Call Tool Request" message. His server processes that request and runs the stock check. It then responds with a "Call Tool Result" message that contains the output, in this case the stock information. The sender of the request is the MCP client, and running the tool is the server's job.